**One handler for old and new events, with a single exit signal**

Past events and live events of a Claude Managed Agents session need the same treatment, and one event can show up more than once across reconnects. The Python reference client for async tools sends both kinds through a single function whose boolean result says whether the turn has finished. A repeated ID is skipped at the top with False. Since history is consumed ahead of the stream, a turn that ended during a disconnect is noticed during the replay. The function is `handle(event)`.

```python
def handle(event) -> bool:
    """Return True when the turn is over."""
    if event.id in seen:
        return False
    seen.add(event.id)
    ...

if any(handle(event) for event in itertools.chain(history, stream)):
    return
```